**So I've turned my text chunks into these long number lists for a Claude RAG project. Where are they supposed to live? What's this "vector" store people mention?**

They go into a vector database. That is a specialized database optimized for storing, comparing and searching through long lists of numbers, which is exactly what embeddings are.

In a retrieval-augmented generation (RAG) pipeline, the vector database holds the embeddings of your text chunks. You fill it ahead of time, as part of preprocessing. Later, when a user asks something, you send it the embedding of the question and ask for the most similar stored embeddings, which identifies the chunk to include in the prompt for Claude.